At a breast health center, a clinical research coordinator reads through long who-can-join paragraphs study by study, using her browser's find function to spot any mention of a gene mutation.

The `search_by_eligibility` tool in Claude's ClinicalTrials.gov connector does that screening across the NIH/NLM registry. It lets clinical research coordinators look for trials that match demographic and clinical criteria such as age and sex. It also supports keyword searches inside the text of the inclusion and exclusion criteria, the conditions for who can and cannot join. Example keywords are "BRCA mutation", "HbA1c > 8%" and "ECOG 0-1".

Having connected ClinicalTrials.gov in Claude, she states the criteria in her prompt, for instance: "What breast cancer trials are accepting BRCA-positive candidates at academic medical centers in California?" She can add an age range or sex to narrow the match.